Suppose a device's MDM policy sets an environment variable that the organization's server-managed settings, fetched from Anthropic, never mention. From Claude Code v2.1.223 onward, the device's value applies even though server-managed settings rank higher. The same happens while Claude Code holds back a cached server value for that variable until the server confirms it. This behavior is the per-key merge of the managed `env` block. It excludes the telemetry unit and any routing variables that a source pairs with a credential key.